**"It's already encrypted, so can we skip the login?"**

Nadia is writing an internal tool server for a catering company's orders. Since Claude reaches it over an encrypted private link, she plans to leave authentication out.

MCP Tunnels (private beta), the link between Claude and MCP servers in a private network, calls for the opposite: each MCP server should require OAuth authentication as described in the MCP spec. The tunnel and TLS layers protect the transport. If those are ever compromised, OAuth at the application layer still prevents unauthorized tool invocation. Configuring it is her organization's responsibility.

A second recommendation goes to Nadia's administrator: enable single sign-on (SSO) for the claude.ai organization. Tunnel tokens are generated from the claude.ai Console, and with SSO enforced, the session controls of the company's identity provider govern admin sessions.